**Deno, Bun and Nitro support in the Anthropic SDK for TypeScript**

The Anthropic SDK for TypeScript is not limited to Node.js. It also supports three runtimes that each have a minimum version:

- Deno v1.28.0 or higher
- Bun 1.0 or later
- Nitro v2.6 or greater

An application on any of these, at or above the listed version, can use the `@anthropic-ai/sdk` package to access the Claude API on a supported runtime.